**Q: The server sets `preferredDisplayMode` to `fullscreen`. The view declares only `inline`. I assumed the server setting wins, but my MCP App never leaves the Claude conversation.**

The server setting doesn't override the view. `availableDisplayModes` is the list of modes that your view supports, passed in the second argument of the MCP Apps SDK `App` constructor in the view's script. If you pass a list without `fullscreen`, the view doesn't support that mode, so it stays in the conversation despite `preferredDisplayMode`. Claude reports the side panel as `fullscreen`, so the panel needs that mode too.

If your view works in both modes, pass this as the second argument:

```js
{ availableDisplayModes: ["inline", "fullscreen"] }
```

Passing no list also works, because Claude then treats the view as supporting both modes.